`AnthropicBedrockMantle`, `AnthropicBedrock`, `AnthropicAWS` and `AnthropicGoogleCloud` are four separate client classes in the Claude SDKs, each tied to one cloud route to Claude. `AnthropicBedrockMantle` connects to Claude in Amazon Bedrock. `AnthropicBedrock` also connects to Bedrock, but through `bedrock-runtime`. `AnthropicAWS` serves Claude Platform on AWS. `AnthropicGoogleCloud` serves Claude Models on Google Cloud (Anthropic managed). Three of the four classes concern Amazon services, so the word "AWS" or "Bedrock" alone is not enough to pick one; the specific route decides the class.